**Our organization has the HIPAA configuration applied. Is there a more complete Claude Code policy example than the basic deny-rules one?**

There is. For organizations with the HIPAA configuration applied, look at `settings-hipaa.json` and `README-hipaa.md` in the settings examples repository:

https://github.com/anthropics/claude-code/tree/main/examples/settings

They give a fuller `managed-settings.json`, the file that carries an organization's enforced Claude Code settings on each machine. The example covers four areas: sandboxing, a network allowlist, credential protections, and local data retention.